**Q: Say the demand letter cites a case and our research tool turns up almost nothing on it. Is the triage skill set up to stop there instead of quietly going to the web or Claude's own memory? That's what a colleague told me.**

Your colleague is right. The `/demand-received` skill in Anthropic's claude-for-legal litigation-legal plugin has a rule headed "No silent supplement." It applies when a query to the configured legal research tool (Westlaw, CourtListener, Trellis, Descrybe or a firm platform) returns few or no results for an authority cited in the demand. Claude is told to report what was found and stop, and not to fill the gap from web search or model knowledge without asking. The skill's reason is that a lawyer, not the skill, decides whether to accept lower-confidence sources.